**Feature helper getters on `IZoomVideoSDK`**

Feature helpers in the Zoom Video SDK for Linux are objects that each control one feature, and they are fetched directly from the SDK object, the `IZoomVideoSDK*`. The Zoom plugin's quick reference shows eight getters, covering audio, video, share, chat, recording, live stream, live transcription and the command channel. The last of them, `getCmdChannel()`, returns an `IZoomVideoSDKCmdChannel*`.

```cpp
IZoomVideoSDKAudioHelper* audio = sdk->getAudioHelper();
IZoomVideoSDKVideoHelper* video = sdk->getVideoHelper();
IZoomVideoSDKShareHelper* share = sdk->getShareHelper();
IZoomVideoSDKChatHelper* chat = sdk->getChatHelper();
IZoomVideoSDKRecordingHelper* rec = sdk->getRecordingHelper();
IZoomVideoSDKLiveStreamHelper* stream = sdk->getLiveStreamHelper();
IZoomVideoSDKLiveTranscriptionHelper* trans = sdk->getLiveTranscriptionHelper();
IZoomVideoSDKCmdChannel* cmd = sdk->getCmdChannel();
```